`write-opinion` is the skill in TechWolf's Content Studio plugin that writes or develops an opinion piece, which its description also calls an "opiniestuk/op-ed". The Claude plugin marketplace listing says to use it when asked to write opinion articles, newspaper pieces, or similar long-form opinion content. It is one of the plugin's eight skills.